Fallback credit tokens follow a platform-specific binding on three cloud offerings: Amazon Bedrock, Amazon Bedrock (bedrock-runtime), and Claude Models on Google Cloud (Google managed). Each binds the token to your caller identity, because workspaces don't exist there. The token is what a refused Messages API request returns so that a retry on another model can be billed less. The feature is in beta on all three platforms.